# Worked example: one subagent-as-tool change, two possible results

Suppose a support system hands device problems to a diagnostics subagent. Following step 4 of the skill in Anthropic's single-agent-loop-kit, the handoff is replaced with a tool named `diagnose_device`, which runs the subagent in a fresh context and returns a structured result to the main agent. The eval is run on this variant, and the comparison can go more than one way.

**If the score holds.** The recommendation is to keep the tool. Cleanup waits until the person agrees, and it is narrow: remove what served only the old handoff. Anything that `diagnose_device` or another subagent still runs on stays where it is. Keeping the tool does not retire the subagent either. The diagnostics subagent goes on having its own prompt, its own owner and its own evals, which the skill lists among the things this step does not fix.

**If the score drops.** The traces are read first, with the skill's three usual causes in mind:

- *The description does not say when to call the tool.* Check whether the text on `diagnose_device` tells the main agent which situations it is for.
- *A required fact was left out of the call.* Check whether the call carried the serial number that the subagent cannot work without.
- *The result was repeated without its caveats.* Count the caveats in the tool's result, then count them in the reply the customer received.

Whichever cause the traces show becomes the recommended fix, which is made only with the person's agreement.